**Q: I remember reading that ChatPlace doubled its users after launching some AI agent. Do I have that right?**

Yes. Anthropic's case study on ChatPlace, an AI growth platform for Instagram creators, reports 2x user growth in the two months following the launch of Virale, the company's AI content agent. Part of that growth came from returning users: the figure includes the reactivation of people who had previously churned, meaning left the product, because of friction in creating content. Virale was built with Claude Code and handles the production sequence from niche research through publication to Instagram in one conversation.